`OfLimited` is the variant of `anthropic.BetaCloudConfigParamsNetworkingUnion` that selects limited networking for a Claude Managed Agents cloud environment in the Anthropic Go SDK. It takes a pointer to `anthropic.BetaLimitedNetworkParams`, where `AllowPackageManagers` and `AllowMCPServers` are set with the `anthropic.Bool` helper. The union is assigned to the `Networking` field of `anthropic.BetaCloudConfigParams`.

```go
cloud := &anthropic.BetaCloudConfigParams{
    Networking: anthropic.BetaCloudConfigParamsNetworkingUnion{
        OfLimited: &anthropic.BetaLimitedNetworkParams{
            AllowPackageManagers: anthropic.Bool(true),
            AllowMCPServers:      anthropic.Bool(true),
        },
    },
}
```